`secret-config.md` in the Claude for Manufacturing plugin bars its skills from filling in a missing commercial rate. A skill may not invent one, may not substitute a plausible industry figure, and may not name an illustrative, typical or industry figure at all: not as an example, not as a range, and not even to explain why it would be wrong. The stated reason is that naming a benchmark puts the number on the page, and that number is the one that gets used.